Three developers porting different files from Python to TypeScript each stopped to work out how to tell integers from floats once both had become plain numbers. Amendment 4 of the run1-toml difference report, kept in Anthropic's code-migration-kit-with-claude-code repository, was meant to end that repeated work.

Written after comparing two ports of toml 0.10.2's `encoder.py`, it proposed extending the int/float row in rulebook section S2 in two ways. First, `Number.isInteger` would be codified as the int/float dispatch, with `isSafeInteger` ruled out. Second, the known accepted losses would be declared, namely that integral floats render without `.0`. With the loss on record, the parity harness, which compares the port's output with the Python original, would normalize it, and individual translators would not have to rediscover the problem.